Everything looked fine in the browser: an architect at an engineering firm finished logging in and saw the confirmation page. The desktop app still wasn't signed in. Her administrator checked the application logs and found `AADSTS7000218`. The firm uses Claude Desktop on 3P with Microsoft Foundry and in-app Entra ID sign-in through the system browser.

When `AADSTS7000218` appears in the application logs after the browser shows the confirmation page, the redirect URI is registered under the **Web** platform. The administrator opens the app registration under **App registrations** in the Microsoft Entra admin center and moves `http://127.0.0.1/callback` under **Mobile and desktop applications**. If the same code turns up with the broker flow instead, the OS identity broker troubleshooting steps apply.